Claude prompt caching's lookback window spans 20 blocks for each breakpoint, a breakpoint being a block marked with `cache_control` in a Messages API request. The marked block counts as position one, so the search covers it and up to 19 positions before it. When no matching cache entry turns up in those 20 checks, the search ends, unless the request has another explicit breakpoint, in which case checking resumes from there.